**Adding up the tokens in a usage row**

Cache reads count toward a row's overall token figure, as the sample response of the Claude API's beta Get Token Usage By Dimension endpoint (`GET /v1/organizations/analytics/usage`) shows. That row has 1,284,500 in `uncached_input_tokens`, 3,200,000 in `cache_read_input_tokens`, 0 in both `cache_creation` fields and 891,000 in `output_tokens`. The sum 1,284,500 + 3,200,000 + 0 + 891,000 equals 5,375,500, which the `usage` object reports as `total_tokens`, the total over every token type.